The Chartography advisor test ran Claude Opus 5.5 at `low` effort as the executor, the model doing the work, with Claude Fable 5.1 as the advisor it could call. Opus 5.5 called it on 1 of 300 tasks. In Anthropic's results the pairing cost about the same as the executor alone and scored 61.7, which is 7 points below the executor alone at the same effort and beyond run-to-run noise.